**Q: A teammate swears that switching environments in Claude Managed Agents never affects agent behavior, since the agent definition is identical. True?**

The definition does stay the same, but some features the agent leans on may not survive. Two to check are environment variable credentials in vaults and repository skill discovery. Both are cloud environment features in Claude Managed Agents (beta), so an agent that depends on either loses it when its sessions move to a self-hosted sandbox, where your worker runs the tools on your infrastructure. The `file` and `github_repository` session resources and the preinstalled runtimes and packages stop working too. If the agent needs vault environment variable credentials or repository skill discovery, keep it in a cloud environment.